**Q: We're splitting samples across two labs. How much specimen detail does the clinical-trial-protocol skill's FDA template expect in the protocol itself?**

For laboratory evaluations, Section 8.1 (Efficacy Assessments) of the template in anthropics/healthcare asks for the specific test components, and for research laboratory assays it asks for the specific assays. In both cases you give the estimated volume and type of specimen each test needs. Because more than one laboratory is involved, you also specify which evaluations or assays each one will perform. Special instructions for preparing, handling, storing and shipping specimens get only a brief explanation in 8.1, and the detailed discussion goes in the study's MOP, a document separate from the protocol.